**Multi-step tasks in the unified Claude experience**

A multi-step task in the unified Claude experience, where chat and Claude Cowork share one conversation, is a task that Claude works through on its own. The steps can include searching the web, reading the user's files, running code, and putting the results together. The user doesn't need to break the work into steps before handing it over.